**Is there a session from Anthropic on running Claude agents securely on Google Cloud?**

Yes. Anthropic and Google Cloud offer an on-demand technical webinar titled "Claude on Google Cloud: Monitoring and Securing Agents at Scale." It is about running Claude agents in production and covers three things: building agents with the Claude Agent SDK, applying guardrails at every tool call, and sending traces and audit events into Google Cloud Observability. The featured speakers are Roy Arsan, who works in Applied AI at Anthropic, and Ivan Nardini, a Developer Relations Engineer (AI/ML) at Google Cloud.